Effort, `display` and `thinking.type` are three Claude Platform controls that serve different goals around thinking, the reasoning that Claude does before it answers. Lower effort gives faster or cheaper responses and still lets Claude think about the rare hard request. Setting `display` to `"omitted"` fits the case where thinking text only needs to be hidden from users. Turning thinking off through `thinking.type` on the Messages API is for narrower cases, such as a short task measured as too slow at `low` effort.